Priya runs a two-person startup that builds a recipe assistant on the Claude API. Every Friday she pastes token counts from her own logs into a spreadsheet and guesses at the bill, and she is never sure that the guess is close.

The Claude Console already reports both things she tracks, so she can manage API usage and its costs without the guesswork. The Usage page, at platform.claude.com/usage, breaks API usage down across models and API keys. The Cost page, at platform.claude.com/cost, shows spending across models. Priya opens the first to see how many tokens the assistant consumes and the second to see what that consumption costs. Both reports are visible to users who hold the Developer, Billing, or Admin role.